Wei set up an automated review job on a CI runner. On her laptop, signed in with a Team plan, Claude Code starts on Opus 5.6. The runner's job uses Sonnet 5.6, even though she never chose a model in either place.

The difference comes from how the runner authenticates. When Claude Code uses a token from `claude setup-token` on a machine with no saved login, such as a CI runner, the default model is Sonnet 5.6. A signed-in Pro, Max, Ultra, or Team account defaults to Opus 5.6.

To make the job use Opus, Wei sets the model explicitly instead of relying on the default. She can use the `--model` flag, the `ANTHROPIC_MODEL` environment variable, or the `model` setting:

```bash
claude --model opus
```

On the Anthropic API, the `opus` alias resolves to Opus 5.6.